Priya builds web front ends and has grown tired of describing browser behavior to her coding agent by hand. She clicks through a page, copies what she sees, pastes it into the chat, and repeats the cycle after every change. She wants the agent to look at the browser for itself.

The Chrome DevTools plugin, listed in the Claude marketplace as chrome-devtools-mcp, addresses this. It lets a coding agent control and inspect a live Chrome browser directly. The agent can act on the page, for example by clicking or navigating, and it can examine the page, for example by reading console messages or inspecting network requests. To use it, Priya asks Claude to interact with her running application in Chrome.